An engineer suspects that a Claude-powered moving-company quote agent fails because "distance" means miles in some places and kilometers in others. Fixing that would touch the system prompt, a tool description and a formatting function. He has heard that tuning should be done one change at a time, so he schedules three separate rounds.

A single round is enough. The "one idea per round" rule in eval hill-climbing (`/claude-api hillclimb`), the loop of changing an app and rerunning a fixed eval, counts hypotheses, not files. A round tests one explanation of why cases fail, here inconsistent units, and the patch for it may touch several places in the codebase. What the rule excludes is slipping an unrelated idea, such as a friendlier sign-off, into the same round, because the result could then not be attributed to either idea.